**Where to begin when adding per-customer IDs to Claude requests**

A developer whose platform needs to give each end customer an opaque ID for its Claude requests is implementing user profiles, and has two entry points. One is to read the user profiles guide. The other is to open Claude Code, making sure it is the latest version, and enter this command:

```
/claude-api user-profiles
```